CLAUDE.md is the file of rules and conventions that Claude loads at launch in Claude Code. It works as guidance and is not enforced configuration. Each line in it competes with all the other lines for Claude's attention, so a file that keeps growing competes more and more with itself. As the length goes up, Claude follows any one rule less reliably. The aim when writing CLAUDE.md is therefore to keep it tight instead of recording everything, because Claude follows a larger share of a lean file.